A computer-science student runs Claude Code under WSL on a Windows 11 laptop, inside her editor's built-in terminal. The text sometimes comes out garbled, and pasting a screenshot of an error does not work.

Claude Code 2.1.157 dealt with both troubles. For the display, she runs:

```
/terminal-setup
```

That release changed the command to disable GPU acceleration in the VS Code, Cursor and Windsurf integrated terminals, to prevent garbled-text rendering.

For images on WSL, version 2.1.157 fixed image paste, which uses the `alt+v` keybinding, and fixed screenshot paste on Windows 11. It also added support for dragging images from Windows Explorer, so she can drag a saved picture of the error in as an alternative to pasting it.